Similar-sounding package names turn up when a student searches for a PHP library to add Claude to a campus lost-and-found board. Before installing anything, he wants to be sure that he has Anthropic's own library and to look at its code.

Two addresses identify the Anthropic PHP SDK. Its source code is on GitHub at `https://github.com/anthropics/anthropic-sdk-php`. Its Packagist page is `https://packagist.org/packages/anthropic-ai/sdk`. The names differ, with `anthropics/anthropic-sdk-php` for the repository and `anthropic-ai/sdk` for the package, and the package name is the one that Composer takes:

```bash
composer require "anthropic-ai/sdk" "guzzlehttp/guzzle:^7"
```

Guzzle is the recommended HTTP client because the SDK configures it for streaming with no additional setup. The SDK requires PHP 8.1.0 or higher.